Nadia, an engineering manager reviewing a teammate's Claude Code plugin, is asked whether a command can approve everything from the Asana connection in one line, since listing each action is tedious.

It can. A wildcard in the command's `allowed-tools` frontmatter field, which names the tools a command pre-allows, covers every tool from one MCP (Model Context Protocol) server:

```markdown
---
allowed-tools: ["mcp__plugin_asana_asana__*"]
---
```

The `*` takes the place of the tool name after the double underscore. The tool-usage reference in the plugin-dev toolkit's mcp-integration skill labels this option "Use Sparingly" and adds a caution: "Only use wildcards if the command truly needs access to all tools from a server." Nadia's review question is therefore what the command actually does. If it only creates tasks, it should list `mcp__plugin_asana_asana__asana_create_task` by name and leave the wildcard out.